**No side door for changing a busy session's agent**

After a session rejects a configuration change mid-run, a developer using Claude Managed Agents (beta) might try editing the agent that the session was based on. That edit is accepted, but it doesn't get around the refusal, since the session holds a separate copy. While any workflow run (an execution of an agent-written workflow) remains open, the session's copy can't be replaced. Once every run has ended, the request to make is an update to the session's `agent`, which until then returns 400.